The first deploy of a meal-delivery support bot fails on the third message entry with a 400 error: `messages.2.output_config: Extra inputs are not permitted`. The developer had just added this line so that Claude Sonnet 5.5 would go lighter on order-status questions:

```json
{"role": "system", "content": [], "output_config": {"effort": "low"}}
```

The message is a per-message effort change, and its shape is right. What the Claude API request lacks is the beta header. Without `mid-conversation-output-config-2026-07-01`, the API answers `messages.N.output_config: Extra inputs are not permitted`, where `N` is the index of the `system` message within `messages`, here 2. In the Python SDK, the remedy is to call `client.beta.messages.create` with `betas=["mid-conversation-output-config-2026-07-01"]`. On the Amazon Bedrock InvokeModel API, the value goes in the body's `anthropic_beta` array.